**Letting Chat run code on files when Unified Claude is off**

Parsing a spreadsheet or PowerPoint attachment in Chat in Claude Desktop on third-party (3P) calls for sandboxed code execution. On a setup with `desktopHome` unset and Unified Claude (the combined chat and task experience) off, that execution is disabled until an admin allows it, and Chat itself must be enabled first. Once allowed, code can run against attachments, plus project folder files when the conversation belongs to a project. The key that grants this is `chatAdvancedFileAnalysisEnabled`.